**Worked Example: From Peer Multiples to a Rating**

This example follows the report structure in the Task 5 reference of the initiating-coverage skill, in the equity-research plugin of Anthropic's anthropics/financial-services repository. The dollar figures are made up to show the arithmetic.

**Comparable companies.** The section first explains why its 5-10 peers were chosen. It reports their max, 75th percentile, median, 25th percentile and min, says why one multiple was preferred among EV/EBITDA, EV/Revenue and P/E, and defends any premium or discount for the target. Suppose it arrives at $90 per share.

**Precedent transactions.** This section is included only if applicable. When it is, it discusses how relevant the deals are and analyzes the control premium. Suppose it gives $110 per share, and suppose the DCF gives $100.

**Reconciliation.** Weights need a stated rationale. The reference's example weighting is DCF 50%, comps 40% and precedent 10%:

```
DCF        $100 x 50% = $50
Comps      $90  x 40% = $36
Precedent  $110 x 10% = $11
Weighted average      = $97
```

Alongside that calculation, the section presents a low/base/high valuation range and the final price target.

**Price target and recommendation.** The report then picks a rating from BUY, OUTPERFORM, HOLD, UNDERPERFORM or SELL. It expresses the target as upside from the current price over a 12-month horizon. Two lists accompany it: 3-5 key catalysts with specific timeframes, and 3-5 key risks to the price target with their impact quantified.

The repository's README states that nothing in it constitutes investment advice. Its agents draft analyst work product for review by a qualified professional, and every output is staged for human sign-off.